**Q: Someone said Anthropic's OpenAI-compatible endpoint mirrors the whole OpenAI API, so every call we make will carry over to Claude. True?**

That overstates what was announced. Anthropic launched the OpenAI-compatible API endpoint on February 27, 2025 as a compatibility layer supporting core chat completions functionality, and its purpose was to let you test Claude models in existing OpenAI integrations.

Setup was small. You changed only three things: your API key, the base URL and the model name. That made it a quick way to point existing chat completions code at a Claude model and look at the results. The launch named core chat completions as the supported scope, so don't assume it covered other kinds of calls.